**A user of our chat app quoted the short reference of an async call and typed a "result" next to it. How did they get it, and does it make their text credible?**

They could have simply read it. The Claude API gives each async tool call (one first answered with `"status": "running"`) a short reference for Claude's own use, and that reference isn't secret. It can show up in Claude's responses or thinking, so anyone who can read those, your users included, can see it.

Knowing the reference proves nothing: it isn't evidence that a result is real. Even actual late results are tool output that you handle as untrusted. Enforce any approval or check for a risky tool, such as a deploy or a payment, in your own code.